**My worker is running, but the queue stats insist `workers_polling` is 0. Why isn't it counted?**

In self-hosted Claude Managed Agents (beta), `workers_polling` counts workers that polled in the last 30 seconds. When it stays at 0, check whichever of these cases applies.

If the worker uses an environment key, confirm that both `ANTHROPIC_ENVIRONMENT_KEY` and `ANTHROPIC_ENVIRONMENT_ID` are set on the worker host.

If you wrote the worker yourself, confirm that its polling requests carry the `Anthropic-Worker-ID` header. Only workers that send this header are included in the count.

You can recheck with the Python SDK from outside the worker host, using your organization API key:

```python
import os

import anthropic

client = anthropic.Anthropic()

stats = client.beta.environments.work.stats(os.environ["ANTHROPIC_ENVIRONMENT_ID"])
print(f"workers_polling={stats.workers_polling}")
```